# Review: a teammate's environment variable notes for Claude Desktop

A teammate on Windows drafted setup notes for local sessions in the Claude Desktop Code tab and asked for review:

```
1. Add the tools folder to PATH in the PowerShell profile.
2. While Desktop is open, give our MCP server DB_HOST=localhost.
3. Put REGION=eu in ~/.claude/settings.json; it always wins.
```

**Step 1: change the location.** `PATH` lists the folders searched for programs such as `npm`. Desktop on Windows ignores PowerShell profiles, so this edit won't reach the session. The note should say to set `PATH` in the user or system environment variables, and then to quit Desktop and open it again.

**Step 2: fix the order and name the place.** The server here is an MCP server defined in `claude_desktop_config.json`. Its variables belong in that server's own `env` block in that file. The sequence is to quit Desktop, add `DB_HOST` to the block, and only then reopen Desktop.

**Step 3: keep the file, drop the claim.** The `env` key in `~/.claude/settings.json` is the right way to reach every local session. It does not always win, though. If `REGION` is already present in the environment Desktop starts the session with, Claude Code ignores the value from the settings file.

Suggested rewrite:

```
1. Set PATH in user or system environment variables; quit and reopen Desktop.
2. Quit Desktop, set DB_HOST in the server's env block, reopen Desktop.
3. Add REGION to the env key in ~/.claude/settings.json
   (ignored if Desktop's starting environment already has REGION).
```